**My verifier fetches the newest checkpoint, checks it, and keeps no state. What am I missing?**

You are missing the protection against a rewritten history, which in the Access Transparency transparency log (beta) comes from the checkpoints you keep. Two separate checks are involved. A signature by a key listed in Anthropic's published key fingerprints proves that a checkpoint, the signed commitment to the log's entries, came from Anthropic's log. A consistency proof from the checkpoint you saved last time proves that the history you already observed only grew. A stateless job can do the first check but has nothing to anchor the second. Save the last checkpoint you verified somewhere durable, and on each run verify a consistency proof from it to the new one.